**Q: I'm new to Claude Code and want to build my first plugin. Is there a command that sets up the skeleton, and can I choose the folder?**

There is: `claude plugin init`, which also answers to the alias `new`.

```bash
claude plugin init <name> [options]
```

It scaffolds the plugin at `~/.claude/skills/<name>/`. The name you pass is used twice, as the directory name and as the `name` in the plugin's manifest. You can't pick a different folder with this command, since it has no flag for another location.

In your next session the plugin loads under the id `<name>@skills-dir`, so `claude plugin init my-helper` gives you `my-helper@skills-dir`. The exception is when your administrator has blocked skills-directory plugins.